# Briefing for organization admins: one setting, three places MCP servers are used

Developers in your organization can attach remote Model Context Protocol (MCP) servers to Claude in several ways. The MCP connector, a beta feature, covers direct Messages API calls and message batches through the `mcp_servers` parameter, and Claude Managed Agents declare MCP servers on the agent. One Console setting governs all three.

| Where MCP servers are used | Setting on | Setting off |
| --- | --- | --- |
| Messages API request with `mcp_servers` | Allowed | The request fails |
| Message Batches API request with `mcp_servers` | Allowed | That request gets an `errored` result |
| Claude Managed Agents session | Allowed | The session can't use MCP servers |

**Finding the control.** It is labeled **Allow access to the MCP connector** and sits on the Capabilities page of the Claude Console, at platform.claude.com/settings/capabilities. An organization admin can turn it off. It starts out on, and flipping it may need up to an hour to take effect.

**Platform coverage.** The setting is offered on the Claude API, Claude Platform on AWS, and Claude Models on Google Cloud (Anthropic managed) only. The connector itself is also in beta on Microsoft Foundry, which is not among the platforms with the setting.

**Cost in batches.** Sending `mcp_servers` through the Message Batches API does not change what an MCP tool call costs. The pricing matches that of MCP tool calls in regular Messages API requests.

**Retention.** Zero data retention (ZDR) arrangements do not cover the MCP connector. Data exchanged with MCP servers, which includes tool definitions and execution results, is retained under Anthropic's standard data retention policy.